**Worked example: three failures while bringing up Claude integrations**

An engineer checks a team's Claude integrations and meets three unrelated problems.

The first appears before any Claude API call. Knowing that `api.anthropic.com`, `platform.claude.com`, and `claude.ai` are switching to certificates with P-384 keys, she requests `https://code.claude.com/docs`, a P-384 site, through the same client, proxy, and TLS settings as production. The handshake ends in `wrong curve`. Her options are TLS 1.3 or the P-384 curve, `secp384r1`, and she turns on TLS 1.3, the recommended choice, which the Claude API is going to require later. She applies it to the proxy's outgoing connections and leaves existing versions and curves on, since disabling them can break connections. She also deletes an intermediate certificate pin; leaf pins would have to go too. Most clients need no changes.

The second problem is a Claude API 400 `invalid_request_error` ending in `block_binding: Extra inputs are not permitted`. A service sets `thinking.block_binding`, a beta field that controls handling of thinking blocks bound to a different conversation, yet omits the `thinking-binding-controls-2026-08-01` header. The fixes for this message are adding the header, turning thinking on, or removing the field. She adds the header.

The third comes from a separate service on Claude Platform on AWS, where each request returns `"Outbound web identity federation is disabled for your account"`. She runs this command a single time for that AWS account, noting that any other AWS account needs its own run:

```bash
aws iam enable-outbound-web-identity-federation
```